**Telling a wrong model ID from throttling in Go**

*`client.Messages.New` returns `err`. How do I know which failure it was?*

Unwrap `err` into an `*anthropic.Error`, the type the Claude API Go SDK returns for all non-2xx responses, and then branch on its HTTP status:

```go
_, err := client.Messages.New(ctx, params)
if err != nil {
    var apierr *anthropic.Error
    if errors.As(err, &apierr) {
        switch apierr.StatusCode {
        case 404:
            // bad model ID or resource
        case 429:
            // back off and retry
        default:
            // other API error
        }
    }
}
```

A 404 points to a bad model ID or resource and isn't retryable. A 429 normally calls for backing off and retrying, with one exception: a 429 caused by a monthly spend cap isn't retryable. Add an `else` to the `errors.As` check for transport-level failures.